A sailing club's Java app keeps its forecast logic in a `WeatherService` object. To reach it from code that Claude triggers, a member had been stashing the object in a static global field, which felt clumsy.

The Java SDK's tool runner (beta) makes that workaround unnecessary. A `BetaRunnableTool` pairs an input class with a function that runs when Claude calls the tool, and since the function is a lambda, it can use objects the application already holds. Create the object first, then reference it inside the lambda:

```java
WeatherService weatherService = new WeatherService();

BetaRunnableTool getWeather = BetaRunnableTool.of(
    GetWeather.class,
    input -> BetaToolResultBlockParam.Content.ofString(
        weatherService.currentWeather(input.location, input.unit)));
```

`GetWeather` is the annotated input class with public `location` and `unit` fields, and `input` is the parsed instance of it. `Content.ofString()` wraps the returned text. A database client or an API wrapper can be used from the lambda in the same manner.